**Q: I want Claude Approvals to ask my own question about each pull request. Do I write the question inside `approvals.yml`?**

The question goes in a separate file. What you're describing is a custom classifier, and it is a folder in your repository, `.claude/classifiers/<name>/`, on the default branch. Inside the folder, a file named `def.yml` defines the classifier.

Two keys in `def.yml` carry the substance. `prompt` holds the question for the Claude model, and `outputs` holds the answers that the model can pick. A classifier that rates risk could be saved at `.claude/classifiers/change_risk/def.yml`. The policy file, `.claude/approvals.yml`, then refers to the classifier by name in a rule. Claude Approvals is available as a public beta to organizations on Team and Enterprise plans.